A bioinformatician calls a slow internal analysis tool through an MCP server from a Code session, and the call keeps timing out. She sets the `MCP_TOOL_TIMEOUT` variable to a larger value, yet the call is cut off at the same point as before.

Her institute runs Claude Desktop on 3P, and the likely reason is the configuration key `mcpToolTimeoutSec`. It holds the organization's per-call MCP tool timeout, applies that timeout to Code sessions as well, and takes precedence over a user-set `MCP_TOOL_TIMEOUT`. As long as the administrator's value is in place, her own variable doesn't decide how long a call may run.

The fix is to ask the administrator to raise `mcpToolTimeoutSec`. It is an always-applied key, so the new value takes effect on every Code session.